A hiking trip planner needs Claude to fetch current conditions at a trailhead town. The town is always needed, but the temperature unit matters only sometimes, and it should be one of two fixed words.

A client tool definition in the Claude Messages API expresses all of that. A client tool is a function that your code runs, described to Claude in the `tools` parameter. A typical definition looks like this:

```json
{
  "name": "get_weather",
  "description": "Get the current weather in a given location",
  "input_schema": {
    "type": "object",
    "properties": {
      "location": {
        "type": "string",
        "description": "The city and state, e.g. San Francisco, CA"
      },
      "unit": {
        "type": "string",
        "enum": ["celsius", "fahrenheit"],
        "description": "The unit of temperature, either 'celsius' or 'fahrenheit'"
      }
    },
    "required": ["location"]
  }
}
```

The `input_schema` is JSON Schema. Listing only `location` in `required` leaves `unit` optional, and `enum` names its two values. Each property carries its own `description`, which is where the planner shows the expected city-and-state format.